Array-bracket query syntax is how the Activity Feed of Anthropic's Compliance API accepts several values for one filter. The parameter name ends in `[]` and is repeated once for each value. It applies to `activity_types[]`, `actor_ids[]`, and `organization_ids[]`. This cURL request passes two activity types along with a start time:

```bash
curl --fail-with-body -sS -G \
  "https://api.anthropic.com/v1/compliance/activities" \
  --data-urlencode "activity_types[]=claude_file_uploaded" \
  --data-urlencode "activity_types[]=claude_chat_created" \
  --data-urlencode "created_at.gte=2026-04-01T00:00:00Z" \
  -H "x-api-key: $ANTHROPIC_COMPLIANCE_ACCESS_KEY" \
  -H "anthropic-version: 2026-10-21"
```